**I've used plenty of UI libraries, but I want to confirm the ordering here. With Zoom's UI Toolkit, pieces like the chat panel should only be shown once the join call has been made, right?**

That's correct. Among the must-remember rules in the ui-toolkit/web skill, which belongs to the partner-built Zoom plugin in anthropics/knowledge-work-plugins, one says never to call Zoom Video SDK UI Toolkit components before `joinSession`.

Components are the toolkit's individual UI pieces. The skill lists methods such as `showControlsComponent()` for the control bar, `showChatComponent()` for the chat panel, `showUsersComponent()` for the participants list and `showSettingsComponent()` for the settings panel. The `joinSession` method starts the video session, so call it first:

```javascript
uitoolkit.joinSession(document.getElementById("container"), config);
```